The App integrations page of the Claude Console, at `platform.claude.com/keys/app-integrations`, is where App Attest registrations for iOS and macOS apps calling the Claude API are revoked. Its list spans every workspace in the organization. The **Workspace** column shows where each integration belongs, and the **Workspace** filter narrows the list to one workspace. At the end of an integration's row, open **More actions** (three dots), select **Revoke**, and confirm. Revocation is permanent.